# Briefing: Reviewing a Draft Plugin Against the Schemas

Reviewers can check a draft plugin against the component schemas of the create-cowork-plugin skill, published in Anthropic's anthropics/knowledge-work-plugins repository. Four checks follow, each with the rule behind it.

**Is the skill written in the right voice?** A skill's SKILL.md uses two voices. The frontmatter description speaks in the third person, opening along the lines of "This skill should be used when...", and puts specific trigger phrases in quotes. The body gives instructions in imperative or infinitive form. A line reading "You should parse the config file" should become "Parse the config file".

**Is the agent name valid?** Agent names run from 3 to 50 characters and may contain lowercase letters, numbers and hyphens only. The first and last characters must be alphanumeric. Under these rules `code-reviewer` is valid, while `code_reviewer` fails for its underscore, `Code-Reviewer` for its capitals, and `-reviewer` for its leading hyphen. Spaces and special characters are also ruled out.

**Does the agent's color suit its work?** The guidelines pair colors with purposes:

- Analysis or review: blue or cyan
- Success-oriented tasks: green
- Caution or validation: yellow
- Critical or security work: red
- Creative or generation work: magenta

**Is a prompt-based hook on a supported event?** Prompt-based hooks are the type recommended for complex logic, and they look like this:

```json
{
  "type": "prompt",
  "prompt": "Evaluate whether this file write follows project conventions: $TOOL_INPUT",
  "timeout": 30
}
```

The schemas list PreToolUse, UserPromptSubmit, Stop and SubagentStop as their supported events. Other events, such as `PostToolUse` and `SessionStart`, are not on that list.